**Q: We want Claude Code in a CI pipeline and in some overnight batch jobs. Nobody will be watching. How do we keep it from sitting on an approval prompt until morning?**

Run it in the Don't ask permission mode. That's the Claude Code mode for any situation with no human available to approve prompts, including CI pipelines, scheduled jobs, and overnight batches.

In Don't ask, an action that would normally raise a prompt is denied automatically. The run therefore keeps moving and never waits on an answer that nobody is there to give. Claude can still do what Manual mode permits without approval, such as file reads inside your working directories, and can use any tools you pre-approved. Pre-approve what the job needs, since anything else that would prompt gets refused.